**I'm new to this. If I apply the Claude Gateway Terraform module, does it or Cloud Run set up the private connection from our office network, or is that somebody else's job?**

It is somebody else's job, namely the operator's or the network team's. On-prem clients need a Private Service Connect endpoint for Google APIs, a Cloud DNS private zone for `run.app`, and on-prem routing to that endpoint. Cloud Run creates none of it. The Terraform module in `examples/gateway/gcp/terraform` of anthropics/claude-code leaves it out as well, because this networking is normally managed centrally in the network/hub project. The module's README advises validating that it is in place before you rely on internal ingress, so check with whoever owns your network first.